When asking AI to build an interface, a builder should be as exact about the desired experience as about a function. The lesson "Discernment for user experience", in the Claude Academy course "AI Fluency for Builders", teaches this standard and picks out one instruction as the counterexample. That instruction only expresses a wish, does not work as a specification, and gets nothing useful from AI. It is the request to "make it look good".